**Open networks in a Managed Agents environment**

An open network in a Claude Managed Agents (beta) environment lets data out. `bash` runs in the sandbox, and with an open network one of its commands can post a file to an outside host. Two controls answer this risk: limited networking, and the domain list of the `web_fetch` tool. They lower the risk of data leaving but do not remove it.